A system that expects plain JSON is a poor match for a stream of SSE (Server-Sent Events) messages. When a Model Context Protocol (MCP) server on the StreamableHTTP transport integrates with such a system, has no need for streamed responses, or is simply meant to return simpler non-streaming HTTP responses, JSON response mode is the option to choose. Clients then see only the final tool result, without progress or log messages. The Python setting is `json_response=True`:

```python
mcp = FastMCP(json_response=True)
```